**Q: Before I roll this out to my team, I want to confirm something. What Anthropic's Corporate Counsel Plugin produces is still a draft that one of our lawyers has to review, correct?**

Correct. The README for the Corporate Counsel Plugin (`corporate-legal`, in the claude-for-legal repository) says: "Every output is a draft for attorney review — cited, flagged, and gated — not a legal conclusion." It also spells out the division of labor. The plugin reads the documents, applies your playbook, finds the issues and drafts the memo. A lawyer then reviews, verifies and decides. A diligence memo from the plugin is therefore material for an attorney to check, and the judgment on it stays with that attorney.